A token provider is an alternative to the `ANTHROPIC_IDENTITY_TOKEN_FILE` path when a GitHub Actions job authenticates to the Claude API with Workload Identity Federation (WIF). The job passes the Anthropic SDK a provider that calls `ACTIONS_ID_TOKEN_REQUEST_URL`, GitHub's token-request endpoint, directly to obtain the OIDC token. Java is the exception: this option is not available there.